**Totalling input for a workload that uses the prompt cache**

An application that reads from and writes to Claude's prompt cache needs no extra step when summing input tokens from OpenTelemetry spans. Cache reads and cache writes have been counted already, so putting the cache attributes into the sum doubles those tokens. Leave the cache attributes out of the total and take the input side from a single attribute, `gen_ai.usage.input_tokens`.